**Timeline: `remaining` across two client-side summaries**

This timeline follows a Python agent that calls `claude-opus-5-6` on the Claude API with a 128,000-token task budget, the advisory allowance covering an agentic loop (beta, header `task-budgets-2026-03-13`). The agent occasionally swaps old messages for a summary it writes itself. The 45,000 figure comes from Anthropic's example; the 30,000 is hypothetical.

| Phase | History sent | `tokens_spent_so_far` | `remaining` |
| --- | --- | --- | --- |
| Before any summary | complete | not needed | omitted |
| After first summary (45,000 removed) | shortened | 45000 | 83000 |
| Requests that follow | shortened, growing | 45000 | 83000 |
| After second summary (30,000 more removed) | shortened | 75000 | 53000 |

From the second phase on, the configuration is:

```python
output_config = {
    "effort": "high",
    "task_budget": {
        "type": "tokens",
        "total": 128000,
        "remaining": 128000 - tokens_spent_so_far,
    },
}
```

**Row one.** While each request contains the whole, uncompacted conversation, the server tracks the countdown. An agent that never rewrites its history stays in this row and never sets the field.

**Row two.** The client-maintained variable covers only messages that have left the history. The inserted summary and the surviving messages are excluded, as the server tallies whatever is still being sent.

**Row three.** The number is frozen, but the field is still present on each call. Its value changes when history is replaced; its presence is constant. Decrementing it per request while resending history gives Claude an under-reported budget and an early finish.

**Row four.** The second removal is added to the first. Subtracting only the latest 30,000 would be wrong, since the figure represents everything removed so far.